After a step finished writing its results, a contractor migrating an old Java web server looked around the side panel for a way to reload it and found none. The live progress pane in the Code Modernization plugin for Claude Code has no refresh button, because it rereads its files on its own. It does so at three moments: after a command writes, when a turn ends, and every 20 seconds while idle. What it reads are the files the plugin's commands write under `analysis/<system>/` and `modernized/<system>/`, along with the legacy code. The contractor only has to wait. The pane is early access and loads only when Claude Code is started with function hooks turned on:

```sh
CLAUDE_CODE_ENABLE_FUNCTION_HOOKS=1 claude
```